A finance-minded engineering manager charts token consumption for a document-summarizing service. She adds cached tokens on top of input tokens, and her totals come out higher than expected.

The token usage attributes on Claude API and Anthropic SDK OpenTelemetry spans explain the overcount. `gen_ai.usage.input_tokens` already includes cache reads and cache writes. `gen_ai.usage.cache_write.input_tokens` counts the tokens written to the prompt cache, and `gen_ai.usage.cache_read.input_tokens` counts the tokens read from it, so adding either to the input figure counts those tokens twice. `gen_ai.usage.output_tokens` holds the output tokens.

All four are integers, and each value covers the span's own step, for example the request or the model request. Only some spans have these attributes; `anthropic.messages.create` is one that does.